**Q: When is it time to fetch the output of a Claude Message Batch, and how often should my Python code check?**

Fetch it once the batch's `processing_status` equals `"ended"`. Anthropic's end-to-end Python example for the Message Batches API polls, meaning it retrieves the batch repeatedly, and sleeps 10 seconds between checks. The call to `results()` comes only after the loop exits:

```python
while True:
    batch = client.messages.batches.retrieve(batch.id)
    if batch.processing_status == "ended":
        break
    time.sleep(10)

for result in client.messages.batches.results(batch.id):
    print(result.custom_id, result.result.type)
```

Each pass reassigns `batch` with a fresh copy, so the status comparison uses current data. Expect the loop to run for a while: most batches complete within 1 hour, and the maximum is 24 hours.